The proposal-builder skill's output template, from Anthropic's Small Business plugin, says the kind of risk note that wins jobs comes from the call transcript, not from the pricing, and that no template would have surfaced it. In its made-up example, the customer contact Dana mentioned "we paid around 8 last time". That price covered two units, so USD 18,650 for five is consistent, but the review suggests that the owner say so in the cover note.